Certain OAuth token endpoints need something that a self-hosted Claude Managed Agents server can't express, even with `client_id`, `scope`, `params`, or `auth` added. There's a way around that. Let the HTTP callback you built obtain the short-lived access token, and have it place the token in the `assertion` field of its reply. The server then forwards that value to your model gateway. In the settings file, keep `supplier: oauth_exchange` and leave the `exchange` block out.